To keep a company's product-legal setup in one editable place, Anthropic's product-legal plugin (in the claude-for-legal repository on GitHub) stores it in plain text at `~/.claude/plugins/config/claude-for-legal/product-legal/CLAUDE.md`. Users can open that file and change it by hand. Its headings run from Who we are, Who's using this, Available integrations and Outputs, through Launch review process, Review framework, Risk calibration and Marketing claims, to Escalation, Connected systems and Seed reviews. The cold-start-interview skill writes the file, and its title is "Product Counsel Practice Profile".